One import and one statement are enough to get a working Anthropic client in Java while developing locally, for example to try Claude Managed Agents (beta). No key appears in the program, which matches the advice never to hardcode one; credentials come from the environment instead.

```java
import com.anthropic.client.okhttp.AnthropicOkHttpClient;

var client = AnthropicOkHttpClient.fromEnv();
```

The class lives in the package `com.anthropic.client.okhttp`, and this default form of initialization in the Anthropic Java SDK is `AnthropicOkHttpClient.fromEnv()`.